"Handle partial responses" is a best practice for code that consumes a Claude API stream. A partial response is content that stops short of the complete message because the stream was interrupted. Streaming delivers content piece by piece, so an application may already have printed or stored part of an answer when the interruption happens. The consuming code should allow for that incomplete content and not assume that what it received is the whole response.